Reordering keys or changing whitespace doesn't break a Claude API retry that carries a credit token from a refusal, because requests are compared after parsing. The retry is also free to alter `model`, `max_tokens`, `stop_sequences`, `stream`, `metadata` and `service_tier`. As the general rule, ten fields stay as the refused request had them: `messages`, `system`, `tools`, `tool_choice`, `mcp_servers`, `thinking`, `output_config`, `cache_control`, `context_management` and `container`. These are the matching rules of fallback credit redemption, which is in beta.